**My manager wants a short brief on upgrading off Claude Sonnet 5.5: where to, what stays, what shifts?**

The suggested destination is Claude Sonnet 5.6, the current Sonnet model. Claude Sonnet 5.5 is still available but is now a legacy model.

Three headline numbers carry over unchanged: the base price of $2 input and $10 output per million tokens, the 1M-token context window, and the 128K-token max output.

Two shifts belong in the brief. The reliable knowledge cutoff, the date through which a model's knowledge is most extensive and reliable, advances from June 2026 to October 2026. The default for the effort parameter, which controls thinking depth, latency, and cost, drops from `high` to `medium` on the Claude API, so requests that never set effort will run at a different level after the switch.